**Store locator with drive-time zones: possible with the Mapbox connector for Claude?**

According to the connector's listing in the Claude marketplace, yes. A store locator is among the builds it names, and it has two parts. Each location appears on the map with its 10-minute drive area, which is the zone reachable by car within 10 minutes. Customers can also search for any address and find the location closest to it. Both parts draw on abilities the listing attributes to the connector: finding addresses and calculating reachability areas for a given travel time, using live Mapbox data.